**How to archive a vault with curl on api.anthropic.com**

These steps use the Claude API's beta Archive a Vault endpoint to archive a vault, which is a store of credentials that agents use during sessions.

1. Put the vault's unique identifier in a shell variable. This string fills `vault_id`, the only path parameter that the endpoint takes.

```bash
VAULT_ID="vlt_011CZkZDLs7fYzm1hXNPeRjv"
```

2. Make sure that `ANTHROPIC_API_KEY` holds your API key. The command passes it as a bearer token in the `Authorization` header.

3. Send a POST with an empty body:

```bash
curl https://api.anthropic.com/v1/vaults/$VAULT_ID/archive \
    -X POST \
    -H 'Content-Length: 0' \
    -H 'anthropic-version: 2026-10-21' \
    -H 'anthropic-beta: managed-agents-2026-04-01' \
    -H "Authorization: Bearer $ANTHROPIC_API_KEY"
```

The `-X POST` option sets the method, and `Content-Length: 0` declares that no body follows. Two Anthropic headers travel with the request, as they do in Anthropic's own examples for this call: `anthropic-version` set to `2026-10-21`, and `anthropic-beta` set to `managed-agents-2026-04-01`.

4. Read the response. A 200 status comes with a `BetaManagedAgentsVault` object, the API's representation of a vault. In Anthropic's sample of that response, `type` is `"vault"` and `id` is `vlt_011CZkZDLs7fYzm1hXNPeRjv`. The sample also includes `display_name`, a `metadata` object such as `{"environment": "production"}`, and the fields `archived_at`, `created_at` and `updated_at`. Comparing the returned `id` with `$VAULT_ID` shows which vault the response describes.